An in-house lawyer at a software firm has finished describing a competitor's misuse of the company's materials. His notes are saved, and he asks what to type to get the actual letter started.

The `demand-intake` skill in the litigation-legal plugin of Anthropic's claude-for-legal repository answers this in its handoff. It has Claude end with this message:

> Intake saved. When ready: `/litigation-legal:demand-draft [slug]`

The command points to `demand-draft`, a separate skill that reads the saved intake and drafts the letter. The slug is the short identifier for the demand, in the form `[type]-[counterparty-short]-[yyyy-mm]`, and it also names the folder that holds `intake.md`. The lawyer substitutes his demand's slug and runs the command at a time he chooses, since the message says "When ready."